**Q: Is there any detailed record of what happened in a Chat or Cowork session, like what was asked and what got approved? And does it get uploaded?**

Yes, there is a record, and no, it isn't uploaded. In Claude Desktop on Claude for Government, both Chat and Cowork sessions write a local audit log to the user's own disk. It captures the text of prompts, Claude's responses, the inputs and results of tools, and permission decisions. The app keeps that log on the device and does not transmit it anywhere, so look for it on the workstation where the session ran.